The Resume Generator demo for the Claude Agent SDK, found in the anthropics/claude-agent-sdk-demos repository, delivers its result as a `.docx` file, the Word document format. The resume it generates is a professional one and is 1 page long. That single-page document is written after the demo has researched the person through web search.